The session sandbox is the execution environment that a Claude Managed Agents (beta) session provides for its agent. Bash, file operations and code execution are handled there, and built-in tools run inside it automatically with no dispatch code in your client. A developer migrating from a Messages API loop therefore stops provisioning a separate sandbox for agent-generated code. Custom tools are the exception to automatic execution, since the client runs those.